**Q: I've been coding for ages with a 1M-token context window, and Token Weather still shows the sun icon. My guess is that this is normal and the window is just huge. Am I right?**

Yes. The README for Token Weather, the Claude Code mod in anthropics/claude-code-playground, says that on a 1M-token window, ordinary work stays at ☀ for a long time, and it adds: "That's accurate."

The forecast follows the share of the full context window in use. ☀ Clear covers anything under 25%, and ☁ Cloudy covers 25–49%. A quarter of a 1M-token window is 250k tokens. The mod's test runs and screenshots used Claude Haiku 4.5 because its 200k window shows the forecast change within a few turns.